**I lead an engineering team, and it feels like every talk on AI is about how individual contributors' jobs are changing. Is "AI as an Engineering Leadership Multiplier" more of the same?**

No, it is aimed at the leader's job. The description of this claude.com webinar, dated Oct 8, 2026, shares your observation that most conversations about AI in engineering focus on how the IC (individual contributor) role is changing. Its argument is that the engineering leadership role is adapting too. According to the description, today's leaders are expected to absorb more context, make higher-quality decisions, stay hands-on, and create clarity across a growing surface area. All four expectations have to be met "within the same finite time."